A clinic network's operations director, reading about health insurers that use agents, asks a practical question: where did they let the software make its first mistakes?

Curative's answer was away from protected health information (PHI), and it advises others to experiment there first. For a long time Gwen, the agent on Claude that negotiates Curative's provider contracts, was barred from PHI, so its early mistakes happened in lower-risk settings. CEO Fred Turner described the sequence: "We learned how to do it there and then transferred it over into PHI land."

As of the November 10, 2026 claude.com article on the company, Curative uses two safeguards where its agents touch PHI. Back-end controls limit what enters a conversation, and agent activity is logged for audit.